**Q: My backend config says `claude-opus-5`. How do I find the matching value in the Claude for Foundation Models Swift package, and will newer models show up on their own?**

The match is `.opus5`, because `ClaudeModel` constants mirror the API model IDs. Each constant also carries that model's capabilities, so you don't declare them yourself:

```swift
ClaudeLanguageModel(name: .opus5, auth: auth)
```

Here `auth` is your credential. Newer models arrive as new constants in releases of the package, which means you see them after updating your dependency. To view the current list, look at `ClaudeModel` in Xcode, and use the Models overview to compare the models. The package is in beta and targets the OS 27 betas, so its APIs might change.